Can a safety restriction or ban triggered by one of your end customers be limited to that customer? It can when Anthropic is able to separate the customer's Claude API requests from your other customers' requests and from the calls you make for yourself. The enforcement action can then target one customer's record and leave the whole organization out of it. Anthropic doesn't need identifying information about the customer for this to work. The Claude Platform feature that provides this separation is the user profile.